**Q: Every Claude Code subagent hook example I find is a `.sh` file. I'm on Windows. What do I do?**

Write the hook script in PowerShell and add `shell: powershell` to the hook entry. Here is a `PreToolUse` hook, which runs before a matching tool call executes, in a subagent's frontmatter:

```yaml
hooks:
  PreToolUse:
    - matcher: "Bash"
      hooks:
        - type: command
          shell: powershell
          command: "./scripts/validate-readonly-query.ps1"
```

The script's job follows the usual hook contract. Claude Code passes hook input to hook commands as JSON via stdin, and a validation script exits with code 2 to block the operation. The `chmod +x` step that accompanies the Bash examples is for macOS and Linux.